**Clearing too little, too often**

A bookkeeping agent reconciles hundreds of invoices in one session. Its author wrote a function that drops the oldest item after every step, and she now wants control over when clearing starts and whether a tiny cleanup is worth doing at all.

Context Editing in the Claude API fits, because what it clears is governed by configuration rather than by hand-written trimming. That configuration includes thresholds and a minimum-to-clear setting, which are the two controls to examine for her two questions.

Before choosing values, she should read what Context Editing actually clears and confirm that it matches the material piling up in her invoice sessions. One warning goes with the switch: Context Editing affects the prompt cache. The thresholds, the minimum-to-clear setting and the cache effect are all described in the Context Editing documentation on platform.claude.com.